The knowledge-wiki quickstart, a Claude Managed Agents tutorial in anthropics/claude-quickstarts, reads a corpus once into a markdown wiki and answers from it afterward. According to its README, the pattern fits any slow-changing corpus that agents query repeatedly. Three uses are named there: M&A due diligence, which is the quickstart's own worked example, legal discovery, and support over product docs.